A team lead named Marcus has four engineers joining a project that will put Claude inside a logistics app. His current onboarding plan is a pile of bookmarked links in no particular order.

Claude Academy has already picked a starting set. Its Claude Platform page, found at academy.claude.com/products/platform, places three courses under the heading "Start here":

- **Claude Platform 101** (1.5 hours), for building from the first API call.
- **Building with the Claude API** (9 hours), the broad course on working with Anthropic models through the Claude API.
- **Introduction to Model Context Protocol** (1 hour), for building MCP servers and clients.

Marcus can replace his bookmarks with these three titles, since they are the courses that the page itself recommends to people beginning on Claude Platform.